**Is there a way to let Claude open and save files on my own computer, instead of me pasting everything into the chat?**

Yes. The Claude plugin marketplace lists an extension called Filesystem, at claude.com/marketplace/plugins/filesystem, that does this. Its one-line summary reads "Let Claude access your filesystem to read and write files." Once it is added, Claude can interact with your local filesystem, meaning the files and folders stored on your machine, and work with them directly. The access covers both directions: Claude can read the contents of files and it can also write files. The marketplace page has an "Add to Claude" link for adding the extension.